**The financial model file in the initiating-coverage skill**

`[Company]_Financial_Model_[Date].xlsx` is the Excel financial model created in Task 2 of Anthropic's initiating-coverage skill (anthropics/financial-services repository). By the time Task 5 assembles the report, it holds both the original modeling tabs and the valuation tabs that Task 3 added, so this single file contains all quantitative data needed for report assembly. The Task 5 workflow tells Claude to open it with the XLSX skill and confirm six tabs: Revenue Model, Income Statement, Scenarios, DCF, Sensitivity Analysis and Comparable Companies.